**Why can't `data` be one more path in my `mkdir -p` line? The tunnel instructions make it with `sudo install` instead.**

The folder needs a specific owner and mode. In a Claude Enterprise MCP tunnel on Docker Compose, `data` has mode `0700` and belongs to user `65532` and group `65532`:

```bash
sudo install -d -m 0700 -o 65532 -g 65532 data
```

Those IDs match the ones the stack's containers run as, which the Compose file sets with `user: "65532:65532"`. The `setup` service, which runs the stack's setup component, mounts the folder and writes its output into it:

```yaml
command:
  - --output=dir:/data   # one of several init arguments
volumes:
  - ./data:/data
```

Run the `install` command from inside the deployment directory, as a user with access to `sudo`.